`user.define_outcome` and numeric `access` values are two client payloads to retire for self-hosted Claude Managed Agents releases after 0.16.0. Outcomes became unavailable, so that event returns a `400` error and the task goes in a `user.message`. Let open outcomes finish before upgrading, or they get no verdict. For a memory store's `access`, the numbers swapped meanings, and a client that sends one gets the other permission with no error. Send `read_only` or `read_write`.